**The `Setting sources` line in Claude Code's `/status`**

`Setting sources` is a line in the output of the `/status` command in the Claude Code CLI. When `managedSourcesBehavior` is `"merge"`, the managed setting that makes Claude Code apply every admin source, this line confirms which sources combined on that machine. A merged policy appears as a list ending in `, merged`, which requires Claude Code v2.1.242 or later:

```text
Setting sources: Enterprise managed settings (remote + file, merged)
```

A lower source can still supply `env` variables without appearing in the list. The card that `/status` opens in the Claude Desktop Code tab doesn't show this line.